**What the `view-pdf` skill leaves out of scope**

The `view-pdf` skill of the PDF Viewer plugin (GitHub repository anthropics/knowledge-work-plugins) drives an interactive viewer for annotating, filling forms and placing signature images. It lists three things as out of scope:

- **Summarization and text extraction.** It tells Claude to use the native Read tool instead.
- **Certified digital signatures.** It does image stamping only.
- **PDF creation.** It works on existing PDFs only.

Its `get_text` action can extract page text, but that is meant for deciding what to annotate rather than for summarizing.